**Which of the Anthropic managed policies come with broad read access, and can I trim it? This is for Claude Platform on AWS.**

`AnthropicReadOnlyAccess`, `AnthropicInferenceAccess` and `AnthropicLimitedAccess` all include the `Get*` and `List*` wildcards, which match every IAM action starting with those verbs. A principal holding any one of these three policies can read every API resource, with a single exception: resources under Safety Cases. So a role that was given `AnthropicInferenceAccess` just to call models also has that wide read access.

To trim it, detach the managed policy and use a custom policy in its place, listing only the actions the principal needs. A caller that only looks up models, for instance, could be allowed `aws-external-anthropic:GetModel` and `aws-external-anthropic:ListModels` by name.